Old tool results in a long merchant agent conversation can be cleared without altering the `messages` list that the host stores. In Anthropic's `commerce-agents` repository this is done by server-side context editing, where the API removes them from its own copy at the request of each turn-loop call. The short conversation of the analysis delegate behind `run_analysis` is excluded and never includes that request. The behavior applies only when a deployment of `merchant_agent_runtime` has set `clear_tool_results_above_tokens`.